**Briefing in questions: the cold-start-interview skill for law school clinics**

*What is it?*
It is the one-time setup that a supervising professor runs for the legal-clinic plugin in Anthropic's claude-for-legal GitHub repository. The command is `/legal-clinic:cold-start-interview`, with optional arguments `--redo` and `--check-integrations`. It covers practice areas, jurisdiction, supervision style and the upload of the clinic's handbook and rules.

*What problem does the plugin address?*
By the skill's own account, clinics face a structural limit on capacity. One professor supervises 5–10 students, each of whom handles a handful of cases alongside classes, and every semester the whole workforce turns over. The plugin aims to reduce the time spent on intake write-up, first drafts, research starting points and status updates, so that more clients are served by the same people and students have more time for analysis and strategy.

*Which questions are asked only once across the legal plugins?*
The company questions go into a shared profile and should not be re-asked if that profile exists. They concern practice setting, company name, industry, what the company sells, size, jurisdictions, regulators, risk appetite and escalation names. Questions about playbook positions, review framework, house style and supervision model remain specific to each plugin.

*How are integrations reported?*
Claude is instructed to give an MCP connector a ✓ only after a tool call to it has actually succeeded. A connector that is configured but has not been tested gets ⚪ and a one-line how-to for confirming it. The skill forbids a ✓ based on `.mcp.json` declarations alone, since that would mislead users into believing a connection works when it doesn't.